**With most APIs I make the request and then listen for the result. Is that also the order for Claude Managed Agents sessions?**

It's the reverse. Connect to the session's Server-Sent Events (SSE) stream first, then send your event. The stream at `GET /v1/sessions/{id}/events/stream` delivers only what happens after the connection opens, so anything emitted between a send and a late connection never arrives on it.

In TypeScript, where `openStream` is a helper that opens the SSE connection and `sendMessage` is one that posts to `POST /v1/sessions/{id}/events`:

```ts
// Correct: open the stream, then send
const stream = await openStream(sessionId);
await sendMessage(sessionId, text);

// Wrong: events emitted before the stream opens never arrive on it
await sendMessage(sessionId, text);
const stream = await openStream(sessionId);
```